A game tester has an unpredictable laptop and does not want to debug Java and npm before the competition. Agent Battle, Anthropic's Minecraft workshop on Claude Managed Agents, hands that job to Claude Code:

```bash
claude --permission-mode acceptEdits
```

The flag lets the shell steps run without a y/n prompt for each. At the prompt he types `/cwc-setup`. Claude installs dependencies, starts the local Minecraft server and bot, connects the bot to the event relay, and fixes what breaks on the machine, such as Java, npm, ports, PEP-668 and stale processes. Setup ends with `▸ ready`, after about 90 seconds on a cold first run and about 25 seconds afterward. Without Claude Code, he can run `./setup.sh`, which is the same script, and troubleshoot it himself.